**Getting an agent without owning the loop**

Building an agent by hand on the Claude API means writing the code that calls Claude, checks the stop reason, runs the requested tools and returns their results. Some developers would rather not own that code. Anthropic offers a way to have this exact loop run on its own infrastructure instead, so the pattern of observe, decide, act and repeat stays the same while Anthropic operates it. That offering is called managed agents.